**My Compliance API export gets a 400 saying the page is too large to read. Retry with backoff?**

No, don't retry that request. On a very large session, the Compliance API's local session messages endpoint (`GET /v1/compliance/apps/sessions/local/{session_id}/messages`), which returns transcripts of sessions run on users' machines and is limited to Claude Enterprise organizations, can reject a page this way.

Check whether the failing request used `order=desc`. If it did, start over and read that session oldest first from its first page: drop both `order` and `page`, and set your client's request timeout to at least 5 minutes.

```bash
curl --fail-with-body -sS \
  "https://api.anthropic.com/v1/compliance/apps/sessions/local/clls_01HxKpLmNoPqRsTuVwXyZaBc/messages" \
  -H "x-api-key: $ANTHROPIC_COMPLIANCE_ACCESS_KEY" \
  -H "anthropic-version: 2026-10-21"
```